**Q: New to this. We offer Anthropic's Enterprise Frontier Safeguards to our customers, and I tried to respond to a Safety Case but got a 403. Is there something I'm supposed to fix?**

Start by finding out who reviews that Safety Case. When a platform offers Enterprise Frontier Safeguards (EFS) on Claude Platform, a customer may review a Safety Case from a bucket of their own. If that describes this case, the response belongs to the customer, so leave it to them. In that situation, the right handling of the 403 error is to stop trying to respond on their behalf and let your customer answer.